A Claude Code agent team should start with 3-5 teammates for most workflows. Agent teams are experimental and off by default; one session acts as the lead and coordinates the teammates, which are separate Claude Code instances with their own context windows. The 3-5 range balances parallel work against a manageable amount of coordination. As a concrete reference point, a job made of 15 independent tasks is well served by 3 teammates at the start.